To keep a skill, agent, hook or MCP server somewhere other than the spot where Claude Code looks by default, a plugin author sets that component's manifest key in `.claude-plugin/plugin.json`. The key is optional, and it either substitutes for the default folder or extends it. Without the key, the files go in the default location. These building blocks of a Claude Code plugin are called components, and besides a default folder and an optional key, every one of them carries a user-visible name.